Optimism about AI agents was close to universal among the people surveyed: 96% said they felt optimistic about the business impact that agents would have at their own company. The number reflects respondents' sentiment about business impact. It comes from the survey carried out with Material for the 2026 State of AI Agents Report, which cites it under the heading "Capability matters more than cost."